A developer building a sprint-planning assistant on Claude Managed Agents wants the agent to query Linear's GraphQL API, with the request made by her own backend. Writing the agent's configuration, she searches for a field in which to put the Linear key.

The key does not go in the declaration. A custom tool meant for host-side calls is declared on the agent with a type, a name and an input schema, and no credentials. In TypeScript:

```ts
tools: [{ type: 'custom', name: 'linear_graphql', input_schema: { /* query, vars */ } }]
```

`type: 'custom'` marks it as a custom tool, `name` is what her code matches on later, and `input_schema` describes the arguments, here a query and its variables. The key stays with her orchestrator, the process that reads the session's SSE stream. It runs the request upon an allowed `agent.custom_tool_use` event and answers with `user.custom_tool_result`.